**Q: I'm putting together a short note for my engineering director on whether we should share our Claude Code sessions with Anthropic. What does Anthropic actually do with them?**

The sharing you mean happens through the Development Partner Program, Anthropic's optional program in which eligible organizations volunteer their Claude Code sessions. Anthropic names three things that this sharing helps it do. It can enhance Claude's coding capabilities for all users, it can improve its models on the basis of actual developer workflows, and it can advance the field of AI-assisted coding. Your note should also say that joining permits Anthropic to use the sessions for model training, and that shared data is stored for up to two years.